# Decision guide: where to look when working on the `ant` web session viewer

The `ant` CLI, Anthropic's official command-line tool for the Claude Platform, serves a browser viewer through `ant beta:sessions connect --web`. In the anthropics/anthropic-cli repository, that viewer is the gzipped file `internal/sessions/web/viewer/viewer.html.gz`, a prebuilt Console session viewer. The right file or command depends on the question.

**Is the question about the config injected into the viewer, or about the send bodies?** Open `internal/sessions/web/server.go`. Both belong to the wire protocol, the format of what the viewer expects from the CLI process, and `server.go` implements those two parts.

**Is it about the SSE (server-sent events) frames?** Go to `internal/sessions/web/hub.go`, which implements that remaining part of the wire protocol.

**Is the goal to learn which viewer build the repository holds?** The answer sits inside the compressed file, in a meta tag called `session-viewer-build`. From the `viewer` directory, this pipeline prints the tag:

```sh
gunzip -c viewer.html.gz | grep -o '<meta name="session-viewer-build"[^>]*>'
```

**Is a newer build of the viewer ready to go in?** Compress it over the existing file. In the command, `path/to/viewer.html` stands for the location of the newer build:

```sh
gzip -9 -n -c path/to/viewer.html > viewer.html.gz
```

The choice of `gzip -9 -n` has a purpose: it keeps the compressed output reproducible.

Protocol questions thus lead to one of two Go files, `server.go` or `hub.go`, and questions about the vendored build lead to `viewer.html.gz`, which is inspected with `gunzip` and replaced with `gzip`.